Lena maintains an open-source library hosted on `github.com`. She runs a deep cloud review on contributors' pull requests, then pastes the results into the discussion by hand so the authors can see them.

Claude Code can do the posting. When the target of ultrareview, the cloud review started with `/code-review ultra`, is a `github.com` pull request, Claude can post the finished findings to that pull request as a comment. The comment comes from Lena's own GitHub account.

The `--post` flag preselects posting in the launch dialog. For pull request 1234, she types:

```text
/code-review ultra --post 1234
```

Posting requires Claude Code v2.1.227 or later. Ultrareview itself requires authentication with a claude.ai account, among other requirements.